When a release misbehaves and members of a Claude Enterprise organization should be served an earlier version, the Plugins API call to make is `POST /v1/organizations/plugins/{plugin_id}`; the same call promotes a version. Other plugin-level jobs map to endpoints like this:

- See every inventoried plugin: `GET /v1/organizations/plugins`
- Add a brand-new plugin: `POST /v1/organizations/plugins`
- Inspect a single plugin: `GET /v1/organizations/plugins/{plugin_id}`
- Remove a plugin: `DELETE /v1/organizations/plugins/{plugin_id}`